**The primary cilia screen case**

The primary cilia case in AI Fluency for Scientists (beta) on Claude Academy concerns a university lab choosing genes for a screen of these antenna-like cell structures. One focused screen can cost upwards of $20,000. The usual method is to go through the literature and add candidates to a spreadsheet one at a time. This lab gave Claude the target instead and asked what should be studied, with Claude working from a map of how molecules relate to each other. When Anthropic wrote it up, the lab was still testing whether Claude's picks beat the spreadsheet.